A tester at a real-estate agency's development shop keeps watching the simulated phone on his computer fail to start reliably. He needs to try the virtual-viewing feature today, and his own Android handset is on the desk.

The Flutter setup guide in the Zoom plugin, a partner-built Claude plugin in Anthropic's knowledge-work-plugins GitHub repository, recommends a physical Android device for Zoom Video SDK apps and says to run on a real phone when emulator startup is unstable. The link is made with ADB (Android Debug Bridge):

```bash
# pairing (from Wireless debugging)
adb pair <ip:pair-port> <pair-code>

# connect (from mDNS connect port)
adb connect <ip:connect-port>
adb devices -l
```

The pairing address, port and code come from Wireless debugging. The connect step has its own placeholder, filled with the mDNS connect port. The last command lists devices, which lets him see whether the phone is attached before he runs the app.